**Q: What is Decagon, and where does Claude come into it?**

Decagon is a software platform that powers customer support. According to Anthropic's customer case study on the company, Decagon uses Claude to create AI agents that deliver hyper-personalized customer service 24/7. The platform integrates with the ticketing systems and customer databases that a company already has. Through those integrations, enterprises in diverse industries can offer white-glove support, meaning highly attentive and individualized service, at scale. The work the agents take on runs from simple inquiries up to complex processes that previously required human agents.